# Worked example: validating a click and testing it without the API

The goal is a `left_click` tool for `computer_toolset_20260801` that rejects bad input, written with the beta toolset helpers of the Anthropic TypeScript SDK. The driver takes its base class and types from `@anthropic-ai/sdk/helpers/beta/toolsets` and passes its options to `super(options)`. Its backend could be a VNC client, a remote-desktop API or xdotool. The one here needs a coordinate for every click and exposes `scale`, `width` and `height`.

```ts
import {
  BetaAbstractComputerToolset20260801,
  ToolError,
  type BetaComputerToolsetOptions,
  type BetaToolsetCallContext,
} from '@anthropic-ai/sdk/helpers/beta/toolsets';
import type { BetaComputerLeftClickInput } from '@anthropic-ai/sdk/resources/beta';

export class MyDesktop extends BetaAbstractComputerToolset20260801 {
  protected backend: Backend;

  constructor(backend: Backend, options: BetaComputerToolsetOptions) {
    super(options);
    this.backend = backend;
  }

  protected override async left_click(ctx: BetaToolsetCallContext, input: BetaComputerLeftClickInput) {
    const c = input.coordinate;
    if (!Array.isArray(c) || c.length !== 2) throw new ToolError('Malformed coordinate.');
    const [x, y] = c.map((v) => v * this.backend.scale);
    if (x < 0 || y < 0 || x >= this.backend.width || y >= this.backend.height)
      throw new ToolError('Coordinate is outside the display.');
    await this.backend.click([x, y], input.text);
  }
}
```

The checks are needed because the SDK passes `input` along unchecked. A missing or malformed field gets a `ToolError`, and so does an off-display point, which should be rejected rather than clamped. Tools that take a `duration`, `repeat` or `scroll_amount` should likewise refuse values that the backend should not honor.

Both messages are fixed phrases. The model reads the text of a `ToolError`, or of any other exception, unredacted while the run carries on, and such text can leak screen content, a host name or a session token. Only a `ToolsetUsageError`, a mistake in your code or options, propagates and stops the run.

To exercise an instance named `desktop` with no API request, hand `toolResult()` a `BetaToolUseBlock` built by hand:

```ts
await desktop.toolResult({ type: 'tool_use', id: 'toolu_1', toolset_name: 'computer', name: 'left_click', input: { coordinate: [640, 360] } });
```

Repeating the call with a negative coordinate should return an `is_error` result.